Claude Opus 5.5 and Claude Opus 4.8 give a concrete case of refusal and fallback cost on Claude Platform. Claude Opus 5.5 declines 20,000 uncached input tokens before any output, and Claude Opus 4.8 answers in 1,000 tokens, assuming the same input count on both models. The retry costs $0.10 for input at $5 per million and $0.025 for output at $25 per million. An unbilled refusal leaves the total at $0.125. A billed refusal adds $0.08 at $4 per million, for a total of $0.205. Prices are in USD.